**When I define an outcome for a Managed Agents session, I should follow it with a "go ahead" user message to get things moving, right?**

No. A Claude Managed Agents session is kicked off with either `user.define_outcome` or `user.message`, and never with both. The outcome event is the kickoff on its own: its `description` states the task and its `rubric` lists the criteria that each iteration is graded against.

Choose by the shape of the job. One checkable deliverable, like a report or a PR, calls for `user.define_outcome`, so the agent revises until the rubric passes. A plain instruction such as "Review the auth module" can go as a `user.message`. In the TypeScript SDK, either event is sent through `client.beta.sessions.events.send(session.id, { events: [...] })`, with just one of the two types used to start the work.